Samir teaches a university course and used the Claude API to draft feedback on practice essays in one bulk job. The job is complete, he has saved what he needs, and he wants to remove it from a terminal without writing a program.

His job is a Message Batch, and a single curl command against the Delete a Message Batch endpoint handles it. He sets `MESSAGE_BATCH_ID` to the batch's ID and `ANTHROPIC_API_KEY` to his API key, then runs:

```bash
curl https://api.anthropic.com/v1/messages/batches/$MESSAGE_BATCH_ID \
    -X DELETE \
    -H 'anthropic-version: 2026-10-21' \
    -H "Authorization: Bearer $ANTHROPIC_API_KEY"
```

The `-X DELETE` flag sets the HTTP method, and the key travels as a bearer token in the `Authorization` header. This works only because the batch has finished processing. Had it still been in progress, Samir would have needed to cancel it first.